`/v1/skills/{skill_id}/versions` is the path under which the Claude API's beta Skills API nests a skill's versions. The `{skill_id}` segment names the parent skill. A POST to this path is Create Skill Version, which adds a version to that skill, and a GET is List Skill Versions, which lists the versions of that skill.

```
POST /v1/skills/{skill_id}/versions
GET  /v1/skills/{skill_id}/versions
```